Anthropic Human Review is the review of a workspace's prompts and responses by a small, specialized team at Anthropic. With Enterprise Frontier Safeguards (EFS), in beta on Claude Models on Google Cloud (Anthropic managed), it is always off. The Claude Console turns it off when you save or create the workspace with your bucket. Once the change takes effect, that team no longer reviews the workspace's new prompts and responses, and your team takes over reviewing Safety Cases.